Lab supplies at a veterinary clinic run out unpredictably, and the clinic's developer wants an assistant that looks up what is on the shelves, considers the result, and still follows its earlier logic when staff ask a follow-up. She would like a small working project to learn from before writing her own.

Anthropic's example "Build an agent that thinks across tool calls" is a close match. Its sample project is a small inventory agent that reasons between tool calls and keeps that reasoning from one turn to the next.

The feature behind it is thinking on the Claude API, the work Claude does before it answers, which a response carries in thinking blocks. Her code must send those blocks back during a tool loop. In other turns, sending them is recommended, because the models that keep earlier blocks use that reasoning.